Nothing obliges an upload to the Claude Files API to carry an expiry. A reference handbook that an application cites repeatedly can be uploaded without `expiresInSeconds`, the builder method that would set one. Java code sees the result on the `FileMetadata` object that describes the file: in the Claude Java SDK, `expiresAt()` comes back as an empty `Optional`. The upload below omits the beta header and so needs SDK 2.56.0 or later.

```java
FileMetadata handbook = client.files().upload(
    FileUploadParams.builder()
        .file(Paths.get("/path/to/doc.pdf"))
        .build());
System.out.println(handbook.id() + " " + handbook.expiresAt());
```